**Q: I don't have patience for twenty back-and-forth questions. How much will the report-builder skill in Anthropic's Small Business plugin quiz me when I describe a report?**

A: It is written to keep questions to a minimum. The skill tells Claude to infer what it reasonably can from your description and to ask only about what is genuinely ambiguous. Its own example is "Sales by location vs last year," which already supplies the metric, the grouping, and the comparison, so Claude is told not to ask about any of those.

Whatever does remain unclear is supposed to arrive in one batch rather than one question at a time. You answer the open points together, and Claude uses them to complete the report's spec.